**Five fields to delete when migrating computer use**

Display dimensions no longer belong in Claude's computer use tool definition once you leave the beta versions `computer_20251124` and `computer_20250124`. Carrying over `display_width_px`, `display_height_px` or `display_number` gets rejected, and so does keeping `name` or `enable_zoom`. Changing `type` alone is therefore not enough: all five fields must be removed wherever present. What remains in the JSON request can be a single field naming the toolset, `computer_toolset_20260801`:

```json
{"type": "computer_toolset_20260801"}
```